An operations manager offboards an employee at noon and removes him from the company's Claude organization. That afternoon, provider logs still show model requests coming from his laptop.

With the Enterprise Admin Console, which Anthropic hosts for Claude Desktop 3P, the app sends model requests to the company's own inference provider. Removing a user from the organization makes Anthropic revoke their Claude Desktop sign-in to that organization, but a running app isn't interrupted, and the removal doesn't end the user's access to the provider. Only at the next launch does the app fail to download the configuration.

To stop requests from an app that is still running, she must also end his access at the inference provider or the identity provider. Her offboarding checklist needs both steps.